A web page can carry malicious text meant to manipulate an AI assistant's instructions, an attack known as prompt injection. As a safeguard, Claude Code has a separate model call read the fetched page and gives Claude the answer from that call in place of the raw content. This behavior belongs to the WebFetch tool, and it holds for most of its fetches, not all of them.